An office manager writes to Claude the way she writes to a busy executive: an apology for the interruption, some history, a bit of internal jargon, and finally a hint at what she needs. The replies address the history and miss the need.

What her prompts lack is clarity, one half of the "clear and direct" technique in the Claude Academy course "Claude with Amazon Bedrock." Being clear in a prompt to Claude means three things:

- Using simple language that anyone can understand.
- Stating exactly what you want, without beating around the bush.
- Leading with a straightforward statement of Claude's task.

So she drops the apology and the jargon and moves the task to the top: "Write a short email announcing the new desk booking rules to all staff."